**Eligibility of Claude Managed Agents features**

Claude Managed Agents features are ineligible for HIPAA readiness without exception. For legacy zero data retention (Legacy ZDR) they are also ineligible, apart from one case: self-hosted Managed Agents. That exception belongs to Legacy ZDR alone, so self-hosting doesn't make Managed Agents eligible under HIPAA readiness on the Claude API.